# How to get from first read to a pilot of unified Claude

Unified Claude puts chat and Cowork into a single experience. These steps cover the first three of the four stages that Claude Academy lays out for moving an organization to it, ending at the point where a pilot begins.

**Step 1: Learn what changes and pass it on.** This stage is named "Understand the change." Start by seeing what will be different for the members of your organization. Once you have read it, forward the information to three groups:

- IT
- Security
- Procurement

**Step 2: Get the security review under way.** The stage called "Review security" asks for two actions. Send the guide to your organization's reviewer, and agree on a date by which the decision will be made.

**Step 3: Settle the setup and begin on a small scale.** In "Set up and pilot," you agree on two things, your settings and your spend, and then you start small. This stage follows the security review and precedes the rollout to everyone.

To check your progress, ask one question per stage. Have IT, security and procurement received the information about what changes? Does the reviewer have the guide, and is there an agreed decision date? Are settings and spend agreed? With those in place and a small start made, the remaining stage is "Roll out to everyone."